**Q: I've seen commitments show up as zero when I pull only a year of data. Am I right that the query window can distort lifetime totals, and does the alts brief guard against it?**

You are right. The `/alts-brief` skill in Anthropic's Claude for Financial Advisors plugin warns that on some platforms, columns such as called-to-date, paid-in and total commitment are computed over the query window. A trailing-12-month pull can then understate called-to-date or return commitments as zero. The skill tells Claude to pull cumulative figures with an inception-wide window and to prefer a field that stores the lifetime total over one computed across a window. When two sources both carry the figure, Claude cross-checks them and surfaces any disagreement instead of silently picking one. The window behind any windowed figure must be stated.